A retailer whose AI pilots have succeeded needs three things to extend them across the whole enterprise, in Anthropic's view. Staff need structured training that builds genuine AI capability. Specialized teams called centers of excellence need domain experts drawn from merchandising, marketing and operations. Governance has to scale as adoption grows while keeping the brand consistent and protecting customer privacy. Anthropic sets out these three requirements in its Enterprise AI Transformation Guide for Retail, under Step 3, which is named "Scale impact."